The `initial_context` field of `intervention_metadata.json` preserves the background material a user supplies to Anthropic's clinical-trial-protocol-skill, found in the anthropics/healthcare repository. During Step 0, when the intervention (a device or drug) is initialized, users can provide substantial documentation, technical specifications or research data. Later steps of the workflow reference this stored context for more informed protocol development.